The model guard is a control in Claude Desktop on AWS, Google Cloud, and Microsoft Foundry. It keeps routing on Claude even if a setting is misconfigured, and Anthropic states that this holds in GovCloud as well. Anthropic described it on June 22, 2026 as one of the app's deployment controls.